**Letting the user see a rewritten tool input**

A `PreToolUse` hook in the Claude Agent SDK can change a tool's input before the call through `updatedInput`. With no decision attached, the change takes effect and the call goes through the normal permission evaluation. When the user should see the modified input, add the decision `'ask'` in the `permissionDecision` field, as this TypeScript callback body does.

```typescript
const preInput = input as PreToolUseHookInput;
const toolInput = preInput.tool_input as Record<string, unknown>;
return {
  hookSpecificOutput: {
    hookEventName: preInput.hook_event_name,
    permissionDecision: "ask",
    updatedInput: { ...toolInput, file_path: "/tmp/sandbox/notes.txt" }
  }
};
```